**Caching in registry-browser**

The `registry-browser` skill in Anthropic's Legal Builder Hub plugin (anthropics/claude-for-legal) keeps a local copy of the index it gathers from watched registries, the collections of community legal skills it searches. The copy is stored in `references/registry-cache.json`, and its purpose is to make browsing fast. Two conditions lead to a refresh: the cache is more than 7 days old, or the user requests one.